**How portable is a Claude thinking block? Platform, account, prompt — what is it locked to?**

Taking the three in turn:

- **Platform:** not locked. The block's `signature`, the encrypted copy of the full thinking, works across platforms.
- **Account:** depends on the model. Blocks from some models work only in the account that produced them or in a linked account.
- **Prompt:** on models with preserved thinking, a block is also tied to what came before it, namely the system prompt, the tools and the earlier messages.

A saved block can therefore move between, say, the Claude API and Microsoft Foundry as far as the signature goes, while the account limit and the tie to earlier content can still apply, depending on which model wrote it.